Buyers comparing mortgage offers in a finance app want to see what the assistant is weighing before its verdict appears. The developer currently fakes this with rotating canned phrases.

The Claude API can stream a real summary of Claude's thinking, which the app shows as it arrives and then follows with the answer. Anthropic's example "Streaming thinking summaries" demonstrates this pattern.

The request sets `display` to `"summarized"` inside `thinking`, since many models default to `"omitted"`, which returns no thinking text. The app picks blocks by `type`: `thinking` blocks feed the summary area, and `text` blocks hold the answer.

Timing differs on Claude Opus 5.6 and Claude Sonnet 5.6. Each summary arrives only after the reasoning ends, no request setting changes that, and a block can still come back empty. To show progress during the wait, the app can stream an estimated token count, which is in beta.